**Contributor guidelines: adding a skill to this repository**

Our team's agent runs on Claude Managed Agents (beta, header `managed-agents-2026-04-01`). Its cloud-sandbox sessions mount this repository, and the platform scans the root `.claude/skills` directory when each one starts. A skill is a folder of instructions and supporting files, anchored by `SKILL.md`.

**Give the skill a folder of its own.** The required path is `.claude/skills/<skill-name>/SKILL.md`. A file saved as `.claude/skills/SKILL.md` has no skill directory enclosing it, and the scan passes over it.

**Skip category folders.** Filing the review skill at `.claude/skills/tools/code-review/SKILL.md` looks tidy, but it sits more than one level deep and goes undiscovered at session start. Put it at `.claude/skills/code-review/SKILL.md`.

**Use the format you already know.** `SKILL.md` here follows the same format as a custom skill uploaded to a workspace. Scripts and resources belong in the skill's folder:

```text
.claude/skills/release-process/SKILL.md
.claude/skills/release-process/scripts/run_checks.sh
```

**Know what the agent sees first.** At the start it receives the skill's name, its description, and where it lives in the sandbox. It reads `SKILL.md` and the bundled scripts and resources once a task matches the skill.

**Treat a skill change as a change to the agent's instructions.** The platform has no review step for repository skills, so this repository falls inside the agent's trust boundary. Whoever can get a commit in can add or rewrite a skill: a contributor, an external pull request that gets merged, or a compromised dependency. Read every diff that touches `.claude/skills` with that in mind.